Templates for writing a CLAUDE.md file, sorted by project type, are stored in `references/templates.md`. That file is referenced by the claude-md-improver skill, which audits and improves CLAUDE.md files as part of the CLAUDE.md Management plugin in the GitHub repository anthropics/claude-plugins-official. A separate reference file, `references/quality-criteria.md`, holds the skill's detailed scoring rubrics rather than its templates.